**I'm covering a fast-growing software company. Does the initiating-coverage skill say anything specific about modeling SaaS names?**

It does. Task 2 (Financial Modeling) of the initiating-coverage skill in Anthropic's anthropics/financial-services repository lists special considerations for high-growth tech/SaaS companies. The model should focus on growth in ARR (annual recurring revenue) and on net retention, and it should be built by product line and geography. It should also consider heavy R&D and S&M (sales and marketing) spend, the timeline on the path to profitability, and unit economics, expressed as LTV/CAC (lifetime value relative to customer acquisition cost).